A training coordinator hears that IT finished "the Microsoft setup for Claude". He opens PowerPoint expecting to work with Claude on a slide deck right there and finds nothing new.

Two products with similar names are easy to confuse here. What IT configured was the Microsoft 365 connector for Claude Desktop in Claude for Government. It works from Claude Desktop, where Claude can read and search Outlook mail, calendar, and OneDrive and SharePoint files, and read Teams chats.

The coordinator is looking for Claude for Microsoft 365, the add-in for Excel, Word, and PowerPoint. It is a separate product and has its own setup, apart from the connector's Entra app registration and its **Microsoft 365** card on the Config page. His request to IT should name the Claude for Microsoft 365 add-in so that the right setup gets done.